**A teammate says the description line in SKILL.md is what really decides when Claude picks up a skill, so I shouldn't dash it off. True?**

Your teammate matches what Anthropic's example-skill template says. That template, part of example-plugin in anthropics/claude-plugins-official, calls the `description` field crucial because "it tells Claude when to invoke the skill." It recommends putting three kinds of content in the field: specific trigger phrases that users might say, keywords that indicate relevance, and the topic areas the skill covers. The template's own description uses quoted phrases such as "show skill format" and "create a skill template" and names a topic area, skill development patterns.